Role-based permissions, domain capture and access to the compliance API are what separate Anthropic's two organization plans for Claude Code. They are additions made by Claude for Enterprise beyond the Claude for Teams offering. A larger organization that has security and compliance requirements is therefore pointed to Claude for Enterprise, while Claude for Teams is aimed at smaller teams that need a quick start.